**"Importing a claude.ai export needs a newer version of this app"**

"Importing a claude.ai export needs a newer version of this app" appears in Claude Desktop on third-party (3P) only on versions before 4.23118.0. Despite the wording, you don't need to update or reinstall the app. Close the import wizard, send any message in a new conversation or task, and wait for Claude's reply. That reply can be slow while Claude Desktop downloads the current Claude CLI binary, the helper program that runs imports. Then open the import wizard again.